**Q: Console or Admin API for setting up an EFS bucket on Google Cloud Storage: how do the steps actually differ?**

They share the middle and differ at the ends. Both paths to Enterprise Frontier Safeguards (EFS, in beta) customer-owned storage use a Terraform file that you download from the Claude Console and apply in your own project.

**Claude Console:** download the file, apply it, and test the result.

**Admin API:** register the bucket with the API, download the file from the Claude Console, apply it, and activate the bucket with the API.

So the API path still includes a Console visit for the file. Registering creates an External Storage, which is Anthropic's record of your bucket, and creates nothing in Google Cloud. The Admin API suits scripted setups or many workspaces.